**A server-wide default plus per-tool entries**

Tool availability for a Model Context Protocol (MCP) server is set in two places in Claude Managed Agents (beta): once for the server's tools as a group, and then tool by tool. A per-tool entry identifies its target with the bare name that the server reports, such as `list_issues`. Only three fields are allowed in it: `name`, `enabled`, and `permission_policy`. These entries make up the `configs` array, the group default is the `default_config` object, and both belong to the server's `mcp_toolset` entry in the agent's `tools` array.